**Knowing when a Claude Code bug report didn't arrive**

After you submit a report through the `/feedback`, `/bug`, or `/share` dialog in Claude Code, the feedback service is expected to confirm it. Without that confirmation you can't count on delivery, and the right assumption is that the report never got through. Claude Code signals this missing confirmation with a message whose first words are `Couldn't send feedback`.